**Prefill plus extended thinking: the outcome**

A prefill is `assistant` text placed last in `messages`, which Claude continues. On Claude 4.5 and earlier models, sending one in a request that also sets `thinking.type` to `enabled` (extended thinking) raises no error. The Claude API handles the call as though thinking were off, and `content` in the response has no `thinking` block. This differs from combining a prefill with `output_config.format`, which these models reject with a 400 error.